**The replies I want from Claude are two sentences long, so why does the sample request for thinking use `max_tokens=16000`?**

The limit has to cover more than those two sentences. On a Messages API request with thinking, the reasoning that Claude does before answering counts toward `max_tokens` along with the answer itself. A call to `claude-opus-5-6` with `thinking={"type": "adaptive"}` draws both from the same allowance, and a hard question can involve lengthy thinking even when the final reply is brief. If you size the limit to the reply alone, you haven't allowed for the reasoning. Pick a `max_tokens` value that leaves room for the thinking and for the answer.